**Where can I trace Managed Agents sessions?**

*We're still picking a platform, and honestly the thing I care about most is watching agent turns and tool calls in our tracing dashboard. Which platforms give me that for Claude Managed Agents?*

Three platforms list OpenTelemetry tracing for Managed Agents as available: the Claude API, Claude Platform on AWS, and Claude Models on Google Cloud (Anthropic managed). All models are supported on each. A traced session has a turn span for each agent turn, and a turn holds spans for its model requests. The other four platforms, namely Amazon Bedrock, Amazon Bedrock (bedrock-runtime), Claude Models on Google Cloud (Google managed) and Microsoft Foundry, list tracing for the Messages API only.